Two questions are worth asking ahead of a new release of the MCP tunnel stack in Claude Enterprise. Do the images come from your own registry? Then the new images must be copied to it. Were the images built for a forward proxy? Then they must be rebuilt on the new release with their digests pinned, since the digests you pinned earlier don't change. Both tasks belong before each upgrade.